One client that handles schema-constrained output from both Claude Haiku 5.5 and a model numbered above 5.5 has four differences to allow for. From Claude Haiku 5.5, streamed pieces are smaller, an enum value may come back with other capitalization than the schema's, an optional field placed before a required one may be missing, and the stop reason is never `schema_enforcement_failed`. Together these make up the response differences of structured outputs on Claude 5.5 and earlier models, a group that also takes in Claude Mythos Preview.